# Briefing: Irregular Patterns in the Zoom Users API

Most endpoints under the Users tag of the Zoom Users API follow the form `/users/{userId}/...`. The endpoint inventory shipped with the partner-built Zoom plugin in Anthropic's knowledge-work-plugins repository shows several places where a guess based on that pattern, or on the usual methods, would be wrong.

**Paths without a user ID.** Four endpoints name a function directly after `/users`. GET `/users/email` checks a user email (`userEmail`), and GET `/users/vanity_name` checks a user's PM room (`userVanityName`). GET `/users/summary` returns the user summary (`userSummary`), while POST `/users/features` updates features for users in bulk (`bulkUpdateFeature`).

**Tokens on two different paths.** The user's ZAK is fetched at GET `/users/me/zak` (`userZak`), with `me` written literally in the path. The `/users/{userId}/token` path does two jobs: GET retrieves a user's token (`userToken`), and DELETE revokes a user's SSO token (`userSSOTokenDelete`).

**PUT where PATCH might be expected.** Updates to a user's `email` (`userEmailUpdate`), `password` (`userPassword`), `status` (`userStatus`) and `presence_status` (`updatePresenceStatus`), each under `/users/{userId}/`, use PUT. Presence status can also be read, through GET `/users/{userId}/presence_status` (`getUserPresenceStatus`).

**Assistants and schedulers are not symmetric.** At `/users/{userId}/assistants`, GET lists, POST adds and DELETE removes assistants, and `/users/{userId}/assistants/{assistantId}` deletes just one. The path `/users/{userId}/schedulers` supports only GET and DELETE, with single deletion at `/users/{userId}/schedulers/{schedulerId}`. The inventory lists no POST for schedulers.